**New to MCP here. I've got a Python client with a working session and a URI string like `docs://documents`. How do I get the data behind it?**

Call `read_resource` on the MCP (Model Context Protocol) session. That URI identifies a resource, which is data the server exposes for inclusion in prompts. Wrap the string in `AnyUrl` from pydantic, await the call, and take the first item of the result's `contents`:

```python
from pydantic import AnyUrl

async def read_resource(self, uri: str) -> Any:
    result = await self.session().read_resource(AnyUrl(uri))
    resource = result.contents[0]
```

At this point `resource` holds the content the server returned. The function still has to check `resource.mimeType` and parse accordingly, since JSON resources need parsing and plain text can be returned as-is.